**When I need an exact Zoom QSS path name, I take it from the reference file and not from the plugin's examples folder. Do I have that the right way round?**

You do. In the Zoom plugin for Claude (GitHub repository anthropics/knowledge-work-plugins), the QSS reference at `skills/rest-api/references/qss.md` says it is meant for endpoint discovery and inventory. It directs readers to the rest-api skill's `examples/` directory, written there as `../examples/`, for orchestration patterns, and it states that this directory is not the canonical source of path names. A path such as `/videosdk/sessions/{sessionId}/users/qos_summary` should therefore come from the reference, whose methods and paths are generated from the official Zoom API Hub `paths` object.